The Model Context Protocol (MCP) Authorization Interest Group gives feedback on authorization-related SEPs (proposals in MCP's SEP process), ext-auth extension drafts, reference implementations, and demos. Authors present them on the group's call and in `#auth-ig` threads, before and during the SEP process. Rough consensus is recorded in meeting notes that sponsors and Core Maintainers can draw on. Problem statements, use-case catalogues, and recommendations are shared in `#auth-ig` threads and on SEP pull requests for SEP authors.